**Worked example: a dependency picker for a Claude Code slash command**

The plugin-dev plugin in anthropics/claude-plugins-official includes a command-development skill, and its interactive-commands reference shows how a slash command can question the user through the AskUserQuestion tool. Pattern 5, Dependency Selection, opens like this:

```markdown
---
description: Select dependencies with multi-select
allowed-tools: AskUserQuestion
---

# Configure Project Dependencies

## Question: Required Libraries

Use AskUserQuestion with multiSelect:

Question: "Which libraries does your project need?"
Header: "Dependencies"
multiSelect: true
Options:
  - React (UI framework)
  - Express (Web server)
  - TypeORM (Database ORM)
  - Jest (Testing framework)
  - Axios (HTTP client)
```

The frontmatter lists a single tool, `AskUserQuestion`. The header is the short label for the question. The reference caps headers at 12 characters so that they display cleanly, and "Dependencies" uses exactly 12.

Setting `multiSelect: true` lets the user pick any combination of the listed libraries. This matches the reference's test for multi-select: turn it on when the user might want any mix of the options, as with a question about enabling logging, metrics, alerts and backups. A question such as "Which database engine?" fails that test, because only one engine can be used, and so it should be single-select.

Once the user has answered, the example command loops over the selections. Suppose the user chooses Express and Jest. The command then runs four steps for Express and the same four for Jest: it adds the library to the package.json dependencies, generates sample configuration, creates usage examples and updates the documentation.